**Worked Example: An M&A Diligence Schema**

In the tabular-review skill of Anthropic's corporate-legal plugin (claude-for-legal repository), a schema defines the columns of the review table. A user arrives at one either by picking a template from `references/`, with the M&A diligence standard as the default, or by describing columns in natural language for Claude to structure. Here are two columns from the skill's example:

```yaml
    - id: change_of_control
      label: "Change of Control"
      type: classify
      options: [silent, consent_required, consent_not_unreasonably_withheld, automatic_termination, notice_only]
      prompt: "Does the agreement address a change of control of the target? What does it require?"
    - id: assignment
      label: "Assignment Restrictions"
      type: classify
      options: [silent, consent_required, consent_not_unreasonably_withheld, freely_assignable, assignable_to_affiliates]
      prompt: "Can the target assign this agreement? What restrictions apply?"
```

Every column carries a stable `id`, a human `label`, a `type` and a `prompt`, which is the question a reviewer reading the document would ask. Both of these columns have the type `classify`, which returns one value from a fixed list, so each also needs `options`. The two lists share `silent`, `consent_required` and `consent_not_unreasonably_withheld`. Change of control adds `automatic_termination` and `notice_only`, while assignment adds `freely_assignable` and `assignable_to_affiliates`.

A classified value is backed by a companion source quote, and the skill's rule that quotes be verbatim covers it. That rule applies to `verbatim`-typed columns and equally to the companion quotes on `classify`, `date`, `duration`, `currency`, `number` and `free` cells.

Claude writes the finished schema to `.review-schema.yaml` next to the output. The file is reusable: the user can edit it, add a column or re-run it against new documents. Claude is told to show it to the user and get confirmation before fanning out to the full document set.